**Stopping scripts in HTML files opened from SSH and WSL sessions**

When people open an HTML file from an SSH or WSL session in the Claude desktop app, an organization can keep that file's scripts from executing. The effect differs by pane: the Browser pane previews the HTML without running scripts, while the **Files** pane displays the file as code. Browsing external sites in the Browser pane carries on as before. Browser pane support needs Claude Desktop v5.1231.0 or later, and file pane support needs v7.37095.0 or later. Administrators get this by setting the managed-only key `disableRemotePreviewScripts` to `true`.